**Why character counts mislead a cost comparison**

Suppose two prompt variants of a Claude application are compared on cost, and the eval runner guesses tokens from the length of each string. The guess can be wrong by enough to make the more expensive variant appear cheaper. Accurate accounting takes the numbers that the Claude API returns with each response and stores them row by row, covering input, output, cache reads and cache writes. All four are found in the response's `usage` block.